**How to turn down Claude Tag in Slack**

Claude Tag, Claude working in a team's Slack channels on Team and Enterprise plans, can be quieted at three levels. Pick the smallest one that solves the noise.

**One thread.** Say so in that thread, in plain words. The command form is @Claude followed by the exact command word:

```
@Claude !mute
@Claude !unmute
```

Muting is per thread by design, so `!mute` never silences a whole channel. Reacting 👎 to one of Claude Tag's replies also mutes that thread, and a later mention that carries a request brings it back.

**One channel.** Change the channel's `How Claude participates` setting. There are three routes:

- Anyone in the channel can tell Claude Tag there.
- A channel member who belongs to your Claude organization can change it on the channel's Configure page.
- An Owner or a Claude Tag admin (on Enterprise, a member whose custom role has the `Claude Tag Admin` permission) can change it on the channel's page in Organization settings.

Whichever route is used, the change applies to everyone's threads in that channel, so check with colleagues before using it to fix a personal annoyance.

The first two routes close when `Channel member edits` is set to `Block`. Claude Tag then declines the change no matter who asks in Slack, and channel members can't make it on the Configure page. A channel manager assigned to the channel can still change it on that page.

**Removal.** To take Claude Tag out of the channel entirely, send:

```
/remove @Claude
```